`anthropics/anthropic` is the only official source address of the Anthropic Terraform provider. When a Terraform configuration uses this address, running `terraform init` installs the provider from the Terraform Registry.

```terraform
source = "anthropics/anthropic"
```

```shell
terraform init
```

The address matters for security. A provider runs with access to the user's Anthropic credentials, so a provider installed from any other address could read those credentials.